**Q: When Claude 2.1 failed Kamradt's needle-in-a-haystack test, did it invent wrong answers?**

The failures Anthropic described were of a different kind. Gregory Kamradt's November 2023 evaluation hid a sentence about eating a sandwich in Dolores Park inside Paul Graham's essays and asked Claude 2.1 about the most fun thing to do in San Francisco. In the negative results, Claude 2.1 often reported that the document did not give enough context to answer, instead of retrieving the embedded sentence. Its replies were variants of "Unfortunately the essay does not provide a definitive answer about the most fun thing to do in San Francisco."